**Q: I'm fairly new to SEO. Ahrefs Site Audit suggests places where my pages could link to each other. I heard a skill in Ahrefs Skills - Automations.app can review those suggestions. Is that true?**

That's true. The skill is called ahrefs-internal-links, and it reviews the Link Opportunities from Ahrefs Site Audit. The plugin's listing in the Claude marketplace gives two kinds of check that it applies: relevance checks and canonical destination checks. The first concerns whether a suggested link is relevant. The second concerns the link's target, where "canonical" refers to the preferred version of a page's URL. The skill reviews the opportunities and belongs to a set of twelve Agent Skills described as read-only.